**Q: First time building anything on Zoom. Where do I even click to create an app that can get live media from meetings and webinars?**

The feature you want is Zoom Realtime Media Streams (RTMS), and the Zoom plugin's `zoom-rtms` skill gives this setup order for meetings and webinars:

1. Open marketplace.zoom.us and go to Develop -> Build App.
2. Choose General App, then User-Managed.
3. Under Features -> Access, turn on Enable Event Subscription.
4. Use Add Events, search for "rtms", and select the RTMS events, such as `meeting.rtms_started`.
5. Go to Scopes -> Add Scopes, search for "rtms" again, and add the scopes, such as `meeting:read:meeting_audio`.

These steps apply to the General App type. Video SDK sessions use a Video SDK App instead.